A neighborhood newsletter service has two pieces: a Go program that calls the Messages API to summarize council agendas, and an agent in Claude Managed Agents that assembles each issue. Both were set up for quick replies. Since issues go out weekly, the owner wants ordinary speed everywhere after moving to Claude Opus 5.6.

Standard speed comes from removing the fast mode setting, which is `speed: "fast"`. Where to remove it depends on the product:

* **Messages API:** delete `speed` from the request, and delete the `fast-mode-2026-02-01` beta header if the code sends it.
* **Claude Managed Agents:** delete `speed` from the agent's `model` object.

In Go and C#, the names are `Speed` and `Model`. The cleanup matters because a Claude Opus 5.6 request that keeps `speed: "fast"` returns an error where fast mode is unavailable and is billed at premium prices where the model has it.